**Q: Cheap traffic goes to `claude-haiku-5-5`, the rest to Sonnet and Mythos. Are those all supported by Claude's client-side fallback?**

`claude-haiku-5-5` is supported, and for the others it depends on the version. Client-side fallback is the beta SDK middleware that retries a refused Messages request on models you list. Twelve models support it:

- **Haiku:** `claude-haiku-5-5`
- **Sonnet:** `claude-sonnet-5-6`, `claude-sonnet-5-5`
- **Mythos:** `claude-mythos-5-2`, `claude-mythos-5-1`, `claude-mythos-5`
- **Opus:** `claude-opus-5-6`, `claude-opus-5-5`, `claude-opus-5`
- **Fable:** `claude-fable-5-2`, `claude-fable-5-1`, `claude-fable-5`

Compare the exact IDs in your configuration with these. Your Sonnet traffic is covered on 5-6 or 5-5, and your Mythos traffic on 5-2, 5-1 or 5.